While reviewing a pull request, Mei notices that her colleague's onboarding tool loops over service accounts and attaches workspaces to each one, while her own older script loops over workspaces and attaches accounts. She worries that the two will produce different kinds of access.

They will not. In the Claude API, `POST /v1/organizations/service_accounts/{service_account_id}/workspaces` (Add Workspace To Service Account) is a mirror of `POST /workspaces/{workspace_id}/service_accounts`. Both create the same membership. The difference is the direction of addressing: the first starts from the service-account side, with the account's ID in the path and `workspace_id` in the body, and the second has the workspace ID in its path.

Mei can approve the tool as written. Her colleague's endpoint needs an OAuth access token with the `org:admin` scope, and Admin API keys are not accepted for it.